**I listed a second repo under `additionalDirectories` in my Claude Code settings. That should stop read-only git commands from prompting there, right?**

It won't, as of Claude Code 2.1.325. That release made read-only git commands ask first whenever they target a repository that is neither the project's own nor one you have trusted. The `additionalDirectories` setting does not lift that prompt. To have those commands run without asking, name the repository with the `--add-dir` flag instead. The project's own repository and repositories you trusted are outside this change.